An agent helping a customer through a web page often needs to show rather than tell: which form field to fill, which part of the page matters, which element to look at. According to the Zoom plugin's customer support co-browsing guide in anthropics/knowledge-work-plugins, each need has a matching tool, with the pen for highlighting fields, the rectangle for important sections and the pointer for specific elements. Together these are the Zoom Cobrowse annotation tools.